**`name`, the one required field of a new environment**

`name` is the only field marked required when an environment is created in Claude Managed Agents (beta, header `anthropic-beta: managed-agents-2026-04-01`). The `description` string is optional. Beside these two, the body carries a `config` object, which holds `type`, `networking` and `packages`, and a `metadata` object of key-value pairs.

```json
{
  "name": "build-env",
  "description": "Used by the build agent",
  "config": {
    "type": "cloud",
    "networking": { "type": "limited" },
    "packages": { }
  },
  "metadata": { "key": "value" }
}
```

`config.type` takes `cloud` or `self_hosted`, and `config.networking.type` takes `unrestricted` or `limited`.